**Claude thought, then asked for a tool. Is that reasoning in the prompt cache as soon as the response comes back to me?**

Not at that point. With thinking in a tool loop on the Claude API, the history is cached when you send the request that carries the tool results, and the thinking blocks in that history are cached with it.

```text
User:      Is flight 212 on time?
Assistant: [thinking 1] [tool_use]
User:      [tool_result, cache breakpoint]
```

Sending this request is what caches the history, `thinking 1` included. The breakpoint sits on the tool result because a thinking block can't have `cache_control`; the block is cached as part of the content before a later breakpoint. When it's read from the cache afterward, it counts as input tokens.